**Slides, supporting data and a pre-read from one request**

A board meeting can call for something to present, numbers to back it up, and a short document to read beforehand. Claude Academy's example has Claude Cowork produce all three and store them locally. The presentation is a .pptx file with a narrative structure, speaker notes and questions the board is likely to ask. The supporting numbers go into an Excel data appendix in .xlsx format. The executive pre-read is a Word document (.docx) two pages long.